**Do I have to write a regex that strips backticks from Claude's moderation verdict before parsing it? Anthropic's Python examples don't seem to have one.**

The examples handle that in the prompt. Both `moderate_message` (the yes/no version) and `assess_risk_level` (the scored version) contain two format instructions: "Respond with ONLY a JSON object" and "Do not include markdown formatting or code fences in your response." With those in place, the code does no cleanup. It picks the first block in `response.content` whose `type` is `"text"` and hands that block's `.text` directly to `json.loads`:

```python
text_block = next(block for block in response.content if block.type == "text")
assessment = json.loads(text_block.text)
```

Here `response` is the result of `client.messages.create`. Keep both sentences when you adapt the prompts, since the parsing step expects bare JSON.